**Q: Say a site slips up and departs from the protocol. Beyond reporting it, what does a protocol drafted with Anthropic's clinical-trial-protocol skill say should happen, and can it change who gets analyzed?**

Four management activities are listed in the clinical-trial-protocol skill from Anthropic's life-sciences repository. Root cause analysis investigates why the deviation happened. Corrective action is implemented to prevent recurrence. Preventive action identifies and addresses potential deviations before they occur. Monitoring trends means tracking deviation rates to identify systemic issues.

The analysis can be affected as well. Major deviations, meaning those that affect participant safety, rights or welfare, data integrity or study results, may exclude a participant from the per-protocol (PP) population. The skill says "may," so it does not present exclusion as automatic.